A museum's visitor-guide app answers questions about exhibits through the Claude API. Its developer has a scored test set, an approved budget and a long list of speed ideas, but no order to try them in. The measured latency search supplies one, in seven stages per workload:

1. Agree the plan: levers (candidate changes) in, levers out and why, budget, cost limit.
2. Run the baseline (the current setup), write down five decision rules, and price the plan with the final re-run held back.
3. Measure caching, then sweep model x effort x thinking.
4. Measure every other change once, then try combinations on the best configurations from the sweep.
5. Choose two results: the best at no more than today's cost, and the best within the cost limit.
6. Remove each kept change once to find its share.
7. Re-run both results in a fresh pass and report those numbers.